**What kind of CA the MCP tunnel setup component creates**

The setup component of a Claude Enterprise MCP tunnel, run by the `tunnel-gateway` proxy image, can create a certificate authority, abbreviated CA. An operator documenting the deployment may want to record which key type such a CA has. With release 3.0.0 of the tunnel stack, a CA produced by setup uses ECDSA P-384.